Some escalations in an on-call shift end up in a partial state, and Anthropic's On-Call Kit logs these on separate lines. A nudge after an acknowledgement followed by silence gets one line. A page that is unconfirmed and moves to the fallback path gets another. A re-fire after acknowledgement is listed too, with the note that it counts as a new decision needing a new entry. In `templates/paging-log.md` of anthropics/oncall-kit, this instruction belongs to the Ladder field:

```
Partial
  states get their own lines: ack-then-silence nudge, re-fire-after-ack
  (new decision, new entry), page-unconfirmed → fallback path.
```